**Setting sources in Claude Tag**

`sources`, on a Slack channel object in the beta Claude API, names the settings level behind each Claude Tag value. For `enabled`, `environment_id`, `guest_policy` and `model`, the nearest level that sets a value decides. Source types include `slack_channel` (the channel itself), `slack_workspace` (a workspace, with a `slack_workspace_id` starting with `slws_`) and `slack_parent_channel` (the channel that a code channel was started from). A parent channel contributes `instructions` and `environment_id` only. The identifier below is a placeholder.

```json
{"type": "slack_workspace", "slack_workspace_id": "slws_..."}
```